For every comment left by members of a climbing gym, the owner wants four things in a spreadsheet: what the comment is about, how certain that label is, a few keywords, and the mood. The developer writing the Python script needs a way to spell out that shape once.

Structured outputs, the Claude Platform feature that makes a response follow a JSON schema, accept a Pydantic model for this in the Python SDK. The class below describes what Claude returns:

```python
from pydantic import BaseModel


class Classification(BaseModel):
    category: str
    confidence: float
    tags: list[str]
    sentiment: str
```

Here `category` and `sentiment` are strings, `confidence` is a floating-point confidence score, and `tags` is a list of strings. The developer passes `Classification` as `output_format` when calling `client.messages.parse()` with a supported model such as `claude-opus-5-6`, and each field maps to one spreadsheet column.